**Q: Zoom Team Chat app. Can a stored refresh token just stop working?**

Yes. A refresh token, the `refresh_token` value that an app stores per user next to `access_token` and `expires_at`, is not permanent. The Team Chat API token management example in the partner-built Zoom plugin, found in Anthropic's knowledge-work-plugins GitHub repository, lists this among its pitfalls: refresh tokens can expire, and they can be revoked. It names two situations, one where the user removes the app and one where an admin blocks the app. Both are actions taken by people outside the app's own code, so an app that has stored the token correctly can still find that it no longer works when the next refresh is attempted.